A freight dispatcher has every answer for a booking form ready and worries that one mistyped field name or option could spoil the finished document. In the pdf skill of the research-agent demo in anthropics/claude-agent-sdk-demos, the last step for a PDF with fillable fields includes a check for this. From the directory holding the skill's FORMS.md, Claude runs:

```
python scripts/fill_fillable_fields.py <input pdf> <field_values.json> <output pdf>
```

The script takes the original PDF and `field_values.json`, the file listing the value for each field, and creates a filled-in PDF at the output path. It also verifies that the field IDs and values provided are valid. If it prints error messages, FORMS.md says to correct the affected fields and try again.